# How to put the Claude widget on an Android home screen

A widget is a small panel that sits on the Android home screen and offers an app's features directly from there. The Claude widget for Android holds three buttons for starting a conversation with Claude.

**Before you begin:** check the Android version on your device. The Claude widget is available on Android 8.0 Oreo and above.

**Steps**

1. Find an empty area of the home screen, then touch and hold it.
2. Tap "Widgets".
3. Look for "Claude" among the widgets and tap it.
4. Drag the Claude widget to the spot where you want it.
5. Release your finger to place it there.
6. If you want a different size, drag the edges of the widget. This last step is optional.

**What you see once it is placed**

The Claude widget shows three quick-access buttons:

- The primary chat button, marked with Claude's spark icon, is for starting a new conversation.
- The camera button is for capturing images and sharing them with Claude.
- The microphone button is for voice dictation, which means speaking to Claude in place of typing.

Placement and resizing use different gestures. You position the widget by dragging the whole widget and releasing it, and you change its size afterward by dragging its edges.